**Is the cheapest Claude API setup in my eval results automatically the winner?**

*My spreadsheet has a pass rate and a dollar figure for each configuration. I was going to sort by cost and ship the top row.*

Sorting on cost alone hides quality, so read the two columns together. Plot every Claude API configuration as a point, with eval score on one axis and cost per task on the other. Then take the Pareto frontier: the configurations that no other configuration beats on one measure without losing on the other. The production cutover decision is read from that set. The cost axis is cost per completed task, not per token. For the cutover itself, the published bar is around fifty cases and at least five trials per configuration.